Ten minutes before a product demo, a developer at a robotics kit company has fixed the bug that took down the service vetting staff requests to Claude. He wants checks back now and doesn't want to sit through a recovery cycle.

Under Inference hooks, a Claude Enterprise feature, sustained failures of the AI security server trip a circuit breaker that stops enforcement. Anthropic then tests for recovery on its own, but nobody is required to wait for that. An Owner can turn **Enforce verdicts** back on at any time, so the developer's quickest route is a message to the Owner once the fix is deployed.

One warning applies during the incident: configuration changes by an Owner stop the automatic recovery checks. If the Owner has edited the Inference hooks configuration since the trip, the team shouldn't count on the breaker resetting itself.